Halfway through a booking, a wedding catering assistant checks a venue's record and learns that the kitchen has no oven. It then goes on to price the hot menu that it had planned at the start. The developer wants the agent to weigh what each lookup reveals before taking another step.

Interleaved thinking on Claude Platform covers this. It is thinking that happens between tool calls: once a tool returns, a model such as Claude Opus 5.6 can reason about the result before it makes the next call or gives its answer. The catering agent can then change course toward a cold menu and drop its opening plan. The feature is part of adaptive thinking, on by default in the Messages API and always on in Managed Agents. Claude Opus 4.5 and Claude Haiku 4.5 interleave only with the deprecated extended thinking and a beta.